Free seats can run low in a Claude Enterprise organization before the invited people have joined. On plans with a finite pool of purchased seats, each unanswered invitation already holds one. An administrator gets seats back by withdrawing invitations through the Admin API, by letting them reach expiry, or by removing members. The invitations tying up seats in this way are those with the status `pending`.